The headline result of an eval hill-climbing run on a Claude-powered app is the test-score delta between the baseline and the winner. The baseline is the starting version, and the winner is the version that scored best on the test split. Both numbers already exist from the per-round runs. When the loop ends, the codebase is put at that winning version before the result is reported.